Jonas, a systems administrator at a shipping firm, blanked the proxy value in his Claude Desktop profile, expecting users' local proxy settings to take over again. They didn't.

A key that a managed profile sets with an empty value, or with a value that Claude Desktop can't read, still makes the app ignore other sources' values for that key and for its related keys. His empty `egressProxyUrl` keeps `egressProxyPacUrl` and `relaunchEnforcementHours` tied to the profile as well.

A related key that the profile doesn't set takes its default, so Jonas sets it in the profile when he wants another value. Doing so extends the chain: adding `relaunchEnforcementHours` makes Claude Desktop take that key's own related key, `configRecheckIntervalMinutes`, from the profile alone too. These per-key relations apply from Claude Desktop 18.19841.0; earlier versions treated most app-behavior keys as one group.